An Enterprise user who can't see their company's page of shared Claude artifacts in the sidebar should ask an owner to enable it in organization settings, because the feature starts switched off on that plan. Team plans have it enabled by default. HIPAA-ready organizations couldn't use it yet when Anthropic announced it on December 9, 2026. Once it is active, Team and Enterprise users open it through the sidebar item named Explore.